Sam's scoring script compares model replies with expected numbers, and it marks a reply such as "There are twelve boxes" wrong because the expected value is "12". He is about to write a parser for every possible phrasing.

The Claude Cookbook recipe "Building evals" (March 3, 2024) handles this in the task design. Its code-based grading example, where standard code scores outputs, is built so that an exact-match grader works. The prompt gives Claude a statement about an animal and ends:

```
How many legs does the animal have? Return just the number of legs as an integer and nothing else.
```

In the recipe's Python run with `claude-opus-4-8`, the outputs were 2, 0 and 5, matching all three golden answers (the expected references) for a score of 100.0%. Sam can end his own prompt with a similar format instruction and keep the simple comparison.